**Q: My custom tools all append to one local report file. I figured the agent calls one tool at a time, so no locking needed. True for Claude Managed Agents with async tools?**

That assumption doesn't hold. In a Managed Agents session created with async tools, tool calls can run at the same time, and the client is responsible for guarding whatever its tools share. Your report file qualifies, and so would a shared dictionary or counter. In Python, a lock around the shared step does the job:

```python
import threading

report_lock = threading.Lock()

def append_to_report(line: str) -> None:
    with report_lock:
        with open("report.txt", "a") as f:
            f.write(line + "\n")
```

Lock the shared resource, and keep running slow tools in the background so that your loop continues to read the event stream.